An engineering manager at an insurance software vendor has watched his team lose afternoons chasing security alerts that nobody could reproduce. He will only accept a new testing service if its reports are real.

Chainguard, available on Claude Marketplace, adds a reproducibility step to its Mythos vulnerability hunting. Each finding is replayed in a fresh, isolated environment "until it lands every time." Chainguard says this eliminates false positives, meaning reported problems that turn out not to be real, along with security noise. The step also decides what gets fixed: Chainguard builds its custom remediation recommendations for the reproducible vulnerabilities. For the manager, the replay is the part to look at closely, since the claim of eliminating false positives is Chainguard's and he can compare it against his team's experience in a trial.